**How to embed Anthropic Sandbox Runtime in a bundled application**

Anthropic Sandbox Runtime (srt) can be used as a library as well as a CLI tool. An application that embeds and bundles it should work through these configuration steps.

1. **Point srt at the JVM agent if the jar ships separately.** On macOS and Linux, srt injects `srt-proxy-agent.jar` into Java programs via `JAVA_TOOL_OPTIONS`. A normal npm install finds the jar under `vendor/java-proxy-agent/`. Consumers that bundle sandbox-runtime and ship the jar separately set `javaAgentJarPath` to its absolute path; nobody else needs the option.

2. **Fix the Linux binaries if `PATH` should not decide.** `bwrapPath` and `socatPath` take absolute paths to `bwrap` (bubblewrap) and `socat`. Confirm that each one is executable, because a path that is not counts as a dependency error and srt does not fall back to searching `PATH`.

3. **Control where `allowAppleEvents` comes from.** This macOS option lets sandboxed commands send Apple Events and Launch Services open requests. The README tells embedders to read it only from trusted user-level configuration and never from project-local files in a checked-out repository, since an attacker-authored project could otherwise elevate its own sandbox permissions.

4. **List protected paths when `filesystem.default` is `"allow"`.** That key, `"deny"` or `"allow"`, determines whether a path named by no list is writable, and it falls back to the top-level `default`. Reads are allowed under either value. With `"allow"`, available on macOS and Linux, `denyRead` and `denyWrite` apply while the mandatory deny paths do not. Whatever must stay as it is has to be listed, such as the embedder's own settings or the folder of a socket whose server runs what it is sent.